Among the three ways to call Claude through AWS, two work without any Anthropic organization. Those are the `bedrock-mantle` and `bedrock-runtime` integrations of Amazon Bedrock. The third creates a fresh organization as part of sign-up, and converting an existing Anthropic organization is not possible in its place. That third route is Claude Platform on AWS, which Anthropic operates.